**Q: How do I remove a batch in the Claude API's beta Message Batches API?**

Send a DELETE request to the path of that batch, with its ID in place of `{message_batch_id}`:

```
DELETE /v1/messages/batches/{message_batch_id}
```

This deletes the Message Batch, the API's term for a batch of Message creation requests. The path is the same one used for retrieval, and only the method differs: GET retrieves the batch and DELETE deletes it. Deleting is also a different operation from canceling. Cancellation has its own endpoint, `POST /v1/messages/batches/{message_batch_id}/cancel`, which may be used any time before processing ends.